**Add key** is the Claude Console button that registers an AWS KMS key for customer-managed encryption keys (CMEK) on Claude Platform on AWS. To reach it, sign in to the Console through AWS and open **Encryption keys** on the Data retention page. Clicking it asks for a **Display name** and the **KMS key ARN**. When the **Encryption keys** section is not on the page, choose **Organization** in the dropdown menu at the top. API endpoints are available for scripting the add and attach steps instead of using the Console.